**Same skill URI, two servers**

Nothing stops two connected Model Context Protocol (MCP) servers from each offering `skill://refunds/SKILL.md`, so a URI alone may not tell a host application which one is meant. Hosts can settle this by adding a per-server prefix to URIs, by scoping per session, or by another method suited to their design. The illustrative host sketch in SEP-2640, the MCP Skills Extension created 2026-04-23, picks an explicit input: its skill-loading tool `read_skill` and its resource-reading tool `read_resource` each take a `server` argument alongside `uri`.